**When usage appears under a project it didn't have at the time**

A `claude_proj_` project's row can include usage that occurred with no project assigned. Two conditions must hold in Claude Platform's Usage and Cost Analytics API, where project reports are beta (`analytics-usage-cost-2026-08-24`). First, the usage dates from before December 15, 2026 (UTC). Second, its session belonged, at the last calculation of the data, to a project whose ID begins with `claude_proj_`. If either condition fails, for instance because the ID begins with `chan_` or the usage is from December 15, 2026 onward, this unassigned usage lands in the rows with no project.